# Troubleshooting the Claude desktop app

**The laptop went to sleep during a long task.**
A task keeps going after you close the Claude window, but one that works in a folder, an app, or the browser on your computer depends on that computer. It must stay on and awake with the desktop app open. Turn on **Keep computer awake** in Settings to stop idle sleep while the app is open, and leave the lid up, because closing it still puts the laptop to sleep. The display can still turn off with this setting on. You can check on the task or answer its questions from the web or the mobile app.

**Pressing Caps Lock doesn't start listening.**
Speaking to quick entry, the small Claude window that opens over other apps, with Caps Lock is a Mac feature and has to be turned on in Settings. Once it is on, press Caps Lock, talk, and press it again. On Linux (beta), dictation isn't available yet.

**Hovering over a window doesn't send a screenshot.**
Showing your screen through quick entry is for Mac, and the first use requires choosing **Turn on screenshots**. After that, hover to send a whole window or drag to capture a region. A file can be attached by dragging it onto the app icon or opening it with Claude.

**Claude asks permission before using a website.**
The built-in browser, a browser panel inside the desktop app that you set as your preferred browser in Settings, asks the first time Claude acts on a site. You can allow it once, allow it always for that site, or deny it.

**Claude acted on a website without asking.**
Check whether you are in Auto mode, where Claude acts on most sites without asking first.